A team lead at a publishing house reports two oddities: one kind of request to the Claude administrators seems unavailable, and members cannot find their usage dashboard. The office systems manager checks whether settings were edited, using the Compliance API endpoint `GET /v1/compliance/activities`. Changed settings appear in the `updates` array of a `ClaudeOrganizationSettingsUpdated` activity, and each oddity has its own type. Admin requests are those that members create, such as a seat upgrade or a limit increase, and `disabled_admin_request_types` tracks which request types are disabled. Its `previous_value` and `current_value` are arrays of strings, so a string found only in `current_value` is newly disabled. The type `member_usage_dashboard_visible` records a change to the member usage dashboard visibility setting, with boolean values. In both entries the value fields are optional and may be null.